**File uploads on a self-hosted server**

Uploading a file to a self-hosted Claude Managed Agents server works as it does on the hosted service, with one addition: the `self-hosted-files-2026-12-09` beta. The requirement reaches beyond uploads. A request that uploads, lists, reads, downloads, or uses a file without the beta gets a `400` error from your server. The Files API is in preview on self-hosted servers and stays off until you provide a file store.